**Our telemetry destination is set to Full content. Will prompts from Message Batches land there too, and can I skip tracing for one particular batch?**

Yes to both. The Claude Platform release notes for December 10, 2026 reported that the Claude API emits `anthropic.messages.create` spans for the requests in a Message Batch when it processes them. With Full content, those spans include the requests' prompts and replies. Volume is worth planning for too, because a large batch can send many spans.

The opt-out works per batch. Send the batch's create request with a `traceparent` header that has the sampled flag off, and these spans are turned off for that batch. Each batch that you want to exclude needs the header on its own create request.